A dimensional inspector has rejected a batch of brackets because they look wrong, but nobody can find a drawing note or specification that the parts break. She asks Claude to take the finding through to a corrective action anyway.

The `inspection-to-capa` skill, part of Anthropic's Claude for Manufacturing plugin in the anthropics/claude-plugins-official repository, covers this case. Step 2 of its chain writes the nonconformance report (NCR) against a cited requirement. When that requirement cannot be located, the skill tells Claude to block the chain at step 2 and never to invent one. The skill calls the block "a complete and honest outcome."

Finding the citation later does not unblock the chain by itself. A quality owner still has to confirm the finding, the cited requirement, the suspect scope and the containment plan at Gate 1.